On the train, Priya worked on a bug in a session on claude.ai. Back at her desk she wants to continue it in VS Code, and she also needs to find an older session tied to a particular git branch.

Claude Code 2.1.33 brought two relevant additions to VS Code. The first is support for remote sessions, which allows OAuth users to browse and resume sessions from claude.ai. The condition is that she is an OAuth user.

The second is more detail in the session picker, the list of sessions to choose from. Version 2.1.33 added the git branch and the message count to it, with support for searching by branch name. Priya searches for her branch's name to locate the older session.